# Troubleshooting: keyboard shortcuts in Claude artifacts

**F6 does nothing in Claude Docs, Claude Slides, or Claude Design.**
Some browsers reserve F6 for their own toolbars. All three editors also accept Cmd+F6 on Mac and Ctrl+F6 on Windows, so switch to that combination. On a Mac laptop there is a second possible cause: when the top row of keys is set to brightness and volume, you need to hold Fn to send a function key, as in Fn+F6 or Fn+Shift+F10.

**A shortcut calls for Home, End, Page Up, or Page Down, and my Mac laptop lacks those keys.**
Hold Fn with an arrow key. Fn+Left arrow gives Home, Fn+Right arrow gives End, Fn+Up arrow gives Page Up, and Fn+Down arrow gives Page Down.

**Tab jumps past buttons and links.**
Safari can skip them when you press Tab. If that happens, press Option+Tab instead.

**Escape won't close the panel that holds the artifact.**
Check where focus is, meaning where your next key press goes. Escape closes the panel only when focus is on the panel itself, and focus then goes back to where you opened the artifact, or to the message box. On one of the buttons in the panel's header, Escape acts on that button. If you opened the artifact on its own page from the Artifacts tab, there is no panel to close.

**Escape won't take me out of the artifact's content.**
Look at the top of the panel. Controls there for viewing the code, copying the content, or downloading it mark a legacy artifact, and legacy artifacts don't have the Escape route out of their content.